**Will the earlier model's thinking still be usable?**

Before handing a running conversation to Claude Opus 5.6, look at which model did the thinking so far. Work from Claude Haiku 5.5, Claude Sonnet 5.6 or Claude Opus 5.5 remains usable, and so does work from their predecessors in the same classes, such as Claude Opus 4.8 or Claude Sonnet 5. For a Claude Fable or Claude Mythos model, the version must be Claude Fable 5.2 or Claude Mythos 5.2. These are the inbound carryover rules for a model switch on the Messages API, where you keep sending the full history.